**No second browser prompt after company login**

Jonas added corporate login to his team's support assistant, but he kept the old code that opens a browser tab for each connected tool server. Support agents still click through an approval page for every service.

With the Model Context Protocol (MCP) Enterprise-Managed Authorization extension, that redirect has to go. The MCP client first obtains an ID-JAG (Identity Assertion JWT Authorization Grant) from the enterprise identity provider. It then exchanges the ID-JAG for an access token directly at the MCP Authorization Server's token endpoint, using this grant:

```
urn:ietf:params:oauth:grant-type:jwt-bearer
```

The client must not redirect the user to the MCP Authorization Server's authorization endpoint. The authorization server validates the ID-JAG and returns an MCP access token, and Jonas's client uses that token to call the MCP server.